**Q: What does the Operations plugin's capacity-plan skill actually look at? Just headcount?**

Headcount is one item among several. The capacity-plan skill, from the Operations plugin in Anthropic's knowledge-work-plugins repository, plans along three dimensions: People, Budget and Time.

The People dimension has four parts. It covers available headcount and skills, so it considers what people can do as well as how many there are. It covers current allocation and utilization, meaning how much of people's time is already committed. Planned hires and the timeline for them are included too. The last part is contractor and vendor capacity, which brings outside help into the plan alongside the team's own staff.